**Answers to our tickets are scattered across a huge knowledge base, and agents often put customers on hold to look in three places. Can a Claude-based support chat help with that, or only with simple FAQ lookups?**

It goes beyond single lookups. Needing information pulled together fast is among the indicators Anthropic gives for automating customer support on Claude Platform. Claude can retrieve material from vast knowledge bases, process it, and combine it quickly. A human agent facing the same question might need time to research it or to consult several sources, which is the delay you're describing. If your slow tickets are the ones whose answer has to be assembled from multiple places, that points toward using Claude for this part of the process.